**When a Message Batch counts as finished**

Processing of a batch submitted to the Claude API through `POST /v1/messages/batches` ends when each of its requests has succeeded, errored, been canceled or expired. Finishing therefore does not mean that all requests succeeded. Before that moment the `MessageBatch` object has no end time to report, and the nullable field for it stays unspecified. Afterward the time appears as an RFC 3339 datetime string in `ended_at`.